Keeping the user safe from further harm even when sandboxed code has been compromised is the reason Anthropic holds sensitive credentials, including git credentials and signing keys, outside its cloud sandbox for Claude Code. Inside, every session gets an isolated environment with full access to its own server. Anthropic released this way of running sessions in the cloud on October 8, 2025 under the name Claude Code on the web.